Claude's bash tool leaves two things to the application that implements it. First, the session state is client-side, so the application has to keep its bash process alive from one turn to the next; the working directory and environment variables persist in that process. Second, the application delivers the output. Nothing streams to Claude while a command runs, and Claude receives the result only when the next request carries the `tool_result` block.